**Image `source.type` in the Claude Messages API: what values are valid?**

There are three: `base64`, `url`, and `file`. The value goes in the `source` object of an image content block and tells the API where the picture comes from.

- `base64` carries the encoded image inside the request, in a `data` field next to a `media_type` such as `image/jpeg`.
- `url` points at the image's web address through a `url` field.
- `file` refers to an image that you uploaded through the Files API.

Pick one source type for each image that you send. Whichever route fits your setup, the media types that the Messages API supports are `image/jpeg`, `image/png`, `image/gif`, and `image/webp`.